Three lines on a city transit agency's Claude usage chart move in the same week: conversations climb, one planner's sessions fall, and artifacts seem to hop between columns. The developer starts hunting for three separate bugs.

All three match one change. On November 20, 2026, the Claude Enterprise Analytics API introduced a new session rule for Chat and Cowork unified, rolled out gradually. It affected the `chat` and `sessions` objects of `chat_cowork_unified_metrics` in List User Activity:

- `chat.distinct_conversation_count` could be higher. A chat counted there on each day that it got a message, even a message that counted in `sessions`.
- `sessions.distinct_session_count` could be higher, or lower for some users.
- Artifact counts could move between `chat` and `sessions`.

Plotting artifacts from both objects shows whether they moved or really dropped.